**What `keep-names.sh` writes to `.env`**

`keep-names.sh`, located in the `compose` directory of a new self-hosted Claude Managed Agents archive, writes the names of the deployment's database and volumes into `.env`. With those names, the upgraded Docker Compose stack finds the data that already exists. After the script succeeds, `.env` and `compose.config.yaml` are copied to the new Compose directory. In this part of the command, `releases` holds the directory with the archive and `<archive>` is its file name without `.tar.gz`:

```bash
sh "$releases/<archive>/compose/keep-names.sh" && cp .env compose.config.yaml "$releases/<archive>/compose/"
```